**Upgrade checklist: Claude Code habits that changed in late May 2026**

Anyone who moved Claude Code from a version before 2.1.147 to 2.1.154 met several familiar features that behaved differently. Running `claude --version` shows which version is installed.

1. **Check what `/model` saves.** Version 2.1.144 (May 19, 2026) had made `/model` affect the current session only, with `d` in the picker setting a default. Version 2.1.153 (May 28, 2026) reversed this to match the IDE: the selection was saved as the default for new sessions, and `s` switched models for the current session only.

2. **Fix a customized keybinding.** Since `s` replaced the `d` action in 2.1.153, a customized `modelPicker:setAsDefault` entry in keybindings.json had to be renamed to `modelPicker:thisSessionOnly`.

3. **Relearn the review command.** Version 2.1.147 (May 21, 2026) renamed `/simplify` to `/code-review` and removed the old cleanup-and-fix behavior. The renamed command reported correctness bugs at a chosen effort level, as in `/code-review high`, and `--comment` posted the findings as inline comments on a GitHub pull request.

4. **Match `/simplify` to the version.** In 2.1.152 (May 27, 2026), `/simplify` invoked `/code-review --fix`, which applied review findings to the working tree after the review and surfaced reuse, simplification and efficiency suggestions. In 2.1.154 (May 28, 2026), `/simplify` became a cleanup-only review that applied its fixes.

5. **Drop the consent step for auto mode.** Version 2.1.152 stopped requiring opt-in consent for auto mode. A separate condition came with 2.1.158 (May 30, 2026), which brought auto mode to Bedrock, Vertex and Foundry for Opus 4.7 and Opus 4.8, with an opt-in of `CLAUDE_CODE_ENABLE_AUTO_MODE=1`.